**I set `"autoMemoryEnabled": true` to force auto memory on, yet Claude Code ran without it. Bug?**

Probably not. In Claude Code, `true` doesn't force anything; it behaves exactly like leaving `autoMemoryEnabled` unset. Auto memory stays on only as long as nothing with higher rank has disabled it for that session. Things that outrank the key include the `--bare` flag, safe mode and the `CLAUDE_CODE_DISABLE_AUTO_MEMORY` environment variable, so check whether one of those was active.

That variable wins over the setting for one session in either direction. It can switch auto memory off when the key is `true`, and it can also switch it on when the key is `false`.